**Q: If my deal turns out to be big or complicated, Anthropic's buying agent passes me to a human, correct?**

Yes. Anthropic's buying agent, the Claude-powered chat agent that sales development leader Carl Johnson described on September 30, 2026, ends each conversation in one of three ways, and a hand-off is one of them:

- **Purchase:** the buyer goes straight to checkout.
- **Hand-off:** for larger or more complex deals, the agent passes the buyer to a sales rep along with the full conversation details.
- **A quick answer:** sometimes that is all a customer needs.

In the hand-off case, the rep therefore receives the whole exchange that you had with the agent.